**Can my reporting Skill look up live exchange rates?**

*It builds a spreadsheet and needs today's rates from a third-party API. I assumed any Skill script could make an HTTP request.*

That depends on where the Skill runs, and on the Claude API the answer is no. Agent Skills there have no network access, so they can neither call external APIs nor reach the internet, and your rate lookup won't get through. In Claude Code, the same Skill would have full network access, equal to any other program on the user's computer, so the lookup is possible. Take care with it even there: Skills that fetch data from external URLs pose a particular security risk, because the fetched content might contain malicious instructions.